**`include_archived` on List Tunnel Certificates**

`include_archived` is an optional boolean query parameter of List Tunnel Certificates, the deprecated Admin API beta endpoint that lists an MCP tunnel's certificates. Its default is `false`, which leaves archived certificates out. Setting it adds them to the results:

```
GET /v1/organizations/tunnels/{tunnel_id}/certificates?include_archived=true
```

The endpoint will be removed after a migration window, and `/v1/tunnels` on the Claude API takes its place.